Roughly an order of magnitude in its own tokens is what a strong lead model paid, on representative benchmark evals, to consume assistance from a cheap helper. That overhead explains why a Claude app does not get cheaper by keeping its strong model and running an inexpensive assistant next to it. Savings appear when the inexpensive model takes over the job and does it instead. An eval-driven cost search sums this up as cheap tokens paying by substitution and never by addition; confirm it on the app's own eval.